A nonprofit has frozen its software budget until the next quarter. Its admin portal must turn down staff who ask for a higher Claude spending cap and send its own message explaining the freeze.

The Spend Limits API handles the refusal for Claude Enterprise organizations. `POST /v1/organizations/spend_limit_increase_requests/{id}/deny` denies a pending spend limit increase request, the record a member creates with **Request more usage** in claude.ai. It needs an Enterprise Admin API key with the `write:spend_limits` scope. The Python SDK call:

```python
client = anthropic.Anthropic()

increase_request = client.beta.organization.spend_limits.increase_requests.deny(
    "slir_01AbCdEfGhIjKlMnOpQrSt", suppress_notification=True
)
```

By default, Anthropic emails the member about a denial, and `suppress_notification=True` stops that email so the portal's explanation replaces it. A denied member can send a new request right away, so the portal may see the same person again.